During an on-call shift, Aisha wants to look at one Claude Tag network rule straight from her terminal. She has no script for it and would rather not write one at two in the morning.

A single curl command against the Claude API's beta Get Bundle Domain endpoint does the job. It retrieves one Bundle Domain, a rule that allows or blocks requests in the sessions that can use its Bundle. Aisha sets `BUNDLE_ID` to the Bundle's identifier (starting with `capp_`), `DOMAIN_ID` to the rule's identifier (starting with `apr_`) and `ANTHROPIC_API_KEY` to her key, then runs:

```bash
curl https://api.anthropic.com/v1/organizations/claude_tag/bundles/$BUNDLE_ID/domains/$DOMAIN_ID \
    -H 'anthropic-version: 2026-10-21' \
    -H 'anthropic-beta: experimental-claude-tag-2026-10-21' \
    -H "Authorization: Bearer $ANTHROPIC_API_KEY"
```

On success the response has status 200 and contains the rule as JSON.